External Storage can be limited so that only Workspaces with one particular user profile may have it attached. Binding the storage to a profile does this, on the condition that the bucket's setup names an identical ID. No later change to the binding is possible, and a new value in Terraform causes replacement (destroy, then re-create). The Anthropic Terraform provider exposes this option as `user_profile_id` on `anthropic_beta_external_storage`.